**Claude said the tests were running, then finished its turn without calling `wait`. How does the final result reach it?**

Your loop delivers it. Anthropic's async tool loop tutorial for the Claude Messages API stores that response, then waits as long as 30 minutes for a running call to finish. When one does, the program sends the late result (the call's final `tool_result`) and makes another request:

```python
MAX_IDLE_SECONDS = 1800

# inside the loop; calls holds the response's tool_use blocks
if not calls:
    add_response(response.content)
    late_results = take_finished(MAX_IDLE_SECONDS)
    if not late_results:
        return
    add_results(late_results)
    continue
```

In this Python code, `take_finished` collects finished background calls, and the two `add_` helpers update the history. The loop ends if nothing finishes within 1800 seconds. It also ends when Claude closes its turn with no call running.